The way a spend limit increase request was settled is expressed in the Claude API in one of two forms. One form is `SpendLimitIncreaseRequestAutoApprovalResolution`, and the other is `SpendLimitIncreaseRequestDecisionResolution`. The type that covers both is `SpendLimitIncreaseRequestResolution`, which the `IncreaseRequestApproveResponse` object uses for one of its fields:

```
resolution: SpendLimitIncreaseRequestResolution or null
```